**Q: One of our connected systems was down when I ran the estate brief. Does Claude wait until it can reach everything before writing?**

No. The estate-and-tax-brief skill in Anthropic's Claude for Financial Advisors plugin tells Claude to write the brief to a markdown file first, whether or not every system answered. A part of the brief whose data was unavailable carries a placeholder sentence and a pending marker in place of content, and questions about what was missing go in chat after the file exists. Only blocking questions hold the file, and each is asked as soon as it arises: an unconfirmed household identity, a book-of-record question (which system is authoritative) that an overlapping read is waiting on, or two systems contradicting each other about an account's present-day titling or beneficiary.